Creating a git commit has its own Claude Code custom slash command in the Claude Agent SDK for Python repository (anthropics/claude-agent-sdk-python). The purpose is stated in one line of the definition's frontmatter, where the description reads "Create a git commit". That definition is a Markdown file named `commit.md`, and its full path inside the repository is `.claude/commands/commit.md`.